**Data subject request sub-categories in `/legal-response`**

Data Subject Requests (DSRs), in which a person asks to access, delete or correct personal data, are the first response category in the `/legal-response` skill of Anthropic's Legal Productivity Plugin. The category has six sub-categories: acknowledgment of receipt, identity verification request, fulfillment response (access, deletion, correction), partial denial with explanation, full denial with explanation, and extension notification.